**Q: What did the run1-toml rulebook specify for decode errors and for loading files?**

In the rulebook for porting Python's toml 0.10.2 to TypeScript (anthropics/code-migration-kit-with-claude-code), `TomlDecodeError(msg, doc, pos)` becomes a class with the same fields, constructed at the same sites:

```ts
class TomlDecodeError extends Error {doc: string; pos: number; lineno: number; colno: number}
```

The ported `load()` is narrower than the Python one. It accepts only a string path or an array of paths. File-like objects get a `TODO(port)` marker, and the code throws `TypeError` for them. The rulebook's reason is that the parity scenarios, which compare Python and TypeScript behavior, do not exercise file-like objects.